**How Claude came to help power Alexa+**

Anthropic announced that its Claude models are helping power Alexa+, an Amazon product. The company did not frame the arrangement as a standalone deal. It described the collaboration as part of its ongoing partnership with Amazon, a partnership whose stated purpose is to deliver advanced AI technology to businesses and consumers around the world.

The announcement followed a period of joint work. Teams from Amazon and Anthropic worked closely throughout the year before it was made. On Anthropic's side, the effort had a named leader: Mike Krieger, the company's Chief Product Officer, led a team that helped Alexa+ get the full benefits of Claude's capabilities.

The technical route between the two products also runs through Amazon, because Alexa+ accesses Claude through Amazon Bedrock. Three names are therefore involved, and each has a separate role. Claude is the family of models that Anthropic supplies, Alexa+ is the product those models help power, and Amazon Bedrock is the service through which Alexa+ reaches them.

Anthropic's verb was "helping power." That wording credits Claude models with a contributing role in Alexa+, and the announcement referred to "Claude models" in general rather than naming a particular version.